**`started_by_user.email_address` differs by endpoint**

`started_by_user.email_address` is the email address of the person who initiated an agent-owned remote session in the Compliance API. Its value depends on the endpoint. The remote session messages endpoint, which returns a session's transcript, does not resolve email addresses, so the field is always null there. The List remote sessions endpoint, `GET /v1/compliance/apps/sessions/remote`, returns the address for users who are still members of an organization the key may read and null for those who are not.